**I passed only `body: true` and header auth broke. Bug?**

*Creating a Claude Managed Agents environment-variable credential via the API. I assumed `header` stays on unless I turn it off.*

That's the intended behavior. `injection_location` selects which request parts receive the real secret, and its create-time defaults depend on whether you send the object at all:

| What you send on create | `header` | `body` |
|---|---|---|
| Field omitted entirely | enabled | enabled |
| `{"header": true}` | enabled | disabled |
| `{"body": true}` | disabled | enabled |

Once the object is present, any field you leave out defaults to `false`, so you created a body-only credential. To get both, omit `injection_location` or set both fields to `true`. These rules cover API creation only. Updates merge fields individually, and credentials created in the Console are header-only by default.